`created_at` is a read-only string on the `anthropic_beta_claude_tag_slack_workspace` data source of the Anthropic Terraform provider. It gives the time the Slack workspace was set up, by whichever route the setup happened. The value does not change for as long as the workspace's `id`, the identifier starting with `slws_`, does not change.

```hcl
output "workspace_created_at" {
  value = data.anthropic_beta_claude_tag_slack_workspace.main.created_at
}
```